A sell-side mandate just landed on Amara's desk. As a second-year banking analyst, she needs a short anonymous pitch for the company, a long marketing document, a letter explaining the bidding steps, and a list of likely acquirers. Her usual method is to copy the last deal's files and overwrite the names.

The investment banking plugin for Cowork, part of Anthropic's open-source financial services set, covers this workload. It drafts CIMs (confidential information memoranda), teasers, and process letters. It also builds buyer lists, runs merger models, and creates strip profiles. Amara adds `https://github.com/anthropics/financial-services` as a marketplace in Cowork, installs the financial analysis core plugin first because the add-ons rely on its shared tools and connectors, and then installs investment banking. Any AI-generated financial analysis needs review by a qualified professional before it is used in decision-making.